# Comparing Roll-Forward Checks Across TRES Finance Reports

A roll-forward check tests whether an opening figure and the period's movements lead to the closing figure. The Report Analysis Playbook, used by the `tres-report-analyzer` skill in the TRES Finance plugin for Claude Code, describes such checks in several reports, and each signals failure differently.

| Report and tab | Failure signal |
|---|---|
| Ledger Reconciliation, Running Token Reconciliation | Non-zero Check (T) |
| Ledger Reconciliation, Running Fiat Reconciliation | Non-zero Check ($) |
| Ledger Reconciliation, Roll Forward Reconciliation | Non-zero "Historical Close - Expected Close" |
| Asset Roll Forward, raw_data | False in Safety Check |

The Running Token check and the Safety Check test the same equation: a failure means Opening + Inflows - Outflows - Fees does not equal Closing. A Running Fiat failure means the fiat flow does not balance. The Roll Forward Reconciliation check applies to a wallet and asset pair, and Claude reports pass versus fail counts of balance IDs, the top 5 largest discrepancies, and whether they cluster on specific wallets or platforms.

For Asset Roll Forward (`ASSET_ROLL_FORWARD`), the playbook asks for total rows, the pass rate, and each failing row with its asset, wallet and gap amount. Claude also lists the top 5 assets by absolute inflow volume, the top 5 by absolute outflow volume, and the total internal transfer volume.

Cost Basis Roll Forward (`COST_BASIS_ROLL_FORWARD`) tracks cost basis. Claude compares opening and closing total cost basis, gives total realized gains, says whether the roll-forward balances, and flags rows with non-zero check columns. It also names the top 5 assets by realized gains and by realized losses, and reports the total change in unrealized gains across the period.